**How do I add a new hire to our Anthropic organization with code?**

*I'm new to Claude Platform and writing an onboarding script in Python. All I have for the new person is an email address. Is that enough?*

An email address and a role are what the call uses. New people come in through an invite, which you create with the Admin API, the part of Claude Platform that manages your organization rather than sending messages. The Python SDK call is:

```python
client.beta.organization.invites.create(email="user@example.com", role="developer")
```

The `email` argument identifies the person being invited, and `role` is the organization role you are inviting them with, `developer` in this example. Note that invites have their own resource, `invites`, separate from `users`, which handles people who are already members.